# Decision guide: which Claude Code interface setting fits?

Match the need to the key. "Any file" means user, project, local, or managed settings.

**"Planning fills my context before the coding starts."** Set `showClearContextOnPlanAccept` to `true` (any file, default `false`). The approval menu that Claude shows after finishing a plan in plan mode then opens with **Yes, clear context and …**, which accepts the plan, empties the conversation context, and implements from only the plan.

**"I don't need the timing line."** The message after each response, such as "Cooked for 1m 6s · done 6:05 PM", is governed by `showTurnDuration` (any file, default `true`). Set it to `false`; `/config` lists it as **Show turn duration**. An older version's value in `~/.claude.json` takes effect when no settings file has the key.

**"I want typos flagged in my prompts."** Use `spellcheck` in user or managed settings after installing aspell, hunspell, or ispell. It underlines misspelled words as you type, examines nothing outside the input box, and is off while unset.

**"The tips distract me."** The spinner line cycles through short feature tips while Claude works. `spinnerTipsEnabled` (any file, default `true`, **Show tips** in `/config`) hides them when `false`.

**"I want different tips."** Choose `spinnerTipsOverride`, an object with the optional fields `tips`, `tipsFile`, `label`, and `excludeDefault`. Your tips join the built-in rotation or replace it; unset, only built-in tips show. Leave `spinnerTipsEnabled` on, because `false` hides your tips as well.

A user settings file for the first four needs:

```json
{
  "showClearContextOnPlanAccept": true,
  "showTurnDuration": false,
  "spellcheck": { "enabled": true, "language": "en_GB" },
  "spinnerTipsEnabled": false
}
```